Two steps get a Claude API federation rule right when you know a workload's SPIFFE ID only as an expected value. First, enter that expected ID when creating the Workload Identity Federation rule. Second, decode one of the workload's JWT-SVIDs (its identity tokens) where the workload runs and compare the claims with what you entered. This procedure is for Idira Secure Workload Access setups that use a custom SPIFFE ID template.